The compose-outreach skill in the Common Room plugin (part of Anthropic's knowledge-work-plugins repository) lays out its outreach process in seven steps. Claude is instructed to look up the target, search the web for external hooks if Common Room signals are thin, read the contact's Spark summary if one is available, identify the best hooks, generate all three message formats, annotate its choices, and enroll the contact. The seventh step is conditional: it happens only when the seller wants to send.